**The `/attachments` path under a Compliance API project**

`GET https://api.anthropic.com/v1/compliance/apps/projects/{project_id}/attachments` is List project attachments in the Claude Enterprise Compliance API. One call returns one page. It takes a Compliance Access Key in `x-api-key` and `anthropic-version: 2026-10-21`.

```bash
curl --fail-with-body -sS -G \
  "https://api.anthropic.com/v1/compliance/apps/projects/claude_proj_01KGp4eZNug9ri4kE35RSppq/attachments" \
  -H "x-api-key: $ANTHROPIC_COMPLIANCE_ACCESS_KEY" \
  -H "anthropic-version: 2026-10-21"
```

For further pages, send the `next_page` token from the response as the `page` query parameter, and repeat until `has_more` is `false`.